A file location and an explanation of what is wrong accompany each bug reported by Claude Code's deep cloud review, so you can turn to Claude and request the fix right away. The findings have been verified, and they arrive as a notification inside the session when the review completes. This is the result format of ultrareview, a research preview feature launched through `/code-review ultra`.